**When is the 1-hour cache duration worth considering for a Claude workload that uses thinking?**

Consider it when individual tasks involve long thinking. The Claude API's prompt cache comes in a 5-minute duration and a 1-hour duration, and a task in which Claude thinks at length can outlast the 5-minute one. Picture a coding agent that reasons for a long stretch on one step: by the time it sends the next request, the 5-minute cache may be gone. The 1-hour cache duration keeps cache hits across tasks like that. It addresses expiry only, so a change to `thinking.type` or `budget_tokens` still misses the cache on messages.